An inventory tool could return an entire catalog when the question is only which items are out of stock. On the Claude API, Claude can write code that iterates over those results, filters out the irrelevant entries and branches on what remains, all before the context window receives anything. Trimming large intermediate results with ordinary loops, filters and branches is what a programmatic tool calling (PTC) script makes possible.